One hundred engineer-years was the estimate a health insurer's team once put on building just a claims system. In 2026, 13 engineers rebuilt that company's claims, prior authorization and finance systems with Claude Code, and all of its agents now run on top of them. According to CEO Fred Turner, the claims system is written in Python, runs in AWS and offers an MCP and an API; he added that "Claude wrote it, so it understands it." The insurer is Curative.